While reviewing his company's Claude Code policy, a security analyst named Kwame notices that one exception approves Xcode's tool server. He asks whether a curious engineer could give some unrelated server the same label and load it.

The answer is yes. The managed setting `allowedMcpConfigFlagServers` (Claude Code v2.1.359 or later) lets named MCP servers be passed with `--mcp-config` while `disableSideloadFlags` is on, and Claude Code checks only the server's name. Any server that a user calls `xcode-tools` passes this check. To limit which servers can run, Kwame lists commands or URLs in a managed allowlist:

```json
{
  "disableSideloadFlags": true,
  "allowedMcpConfigFlagServers": ["xcode-tools"],
  "allowManagedMcpServersOnly": true,
  "allowedMcpServers": [
    { "serverCommand": ["/Applications/Xcode.app/Contents/Developer/usr/bin/mcpbridge"] }
  ]
}
```

A `serverCommand` entry matches the command and its arguments exactly; this path is for Xcode in its default location. The `allowManagedMcpServersOnly` key keeps users from adding allowlist entries of their own.